The `Enabled` setting under `## Matter workspaces` in the practice-level CLAUDE.md controls whether the matter-workspace skill of Anthropic's privacy-legal plugin (claude-for-legal repository) runs. When it is `✗`, the skill tells Claude not to raise an error, because the disabled state is the expected one for in-house users. Claude is told to explain that matter workspaces are off and to suggest that anyone who actually works across multiple clients re-run setup and select a private-practice setting:

```
/privacy-legal:cold-start-interview --redo
```